Before a release, a QA tester named Farida wants two lists from Linear: tasks tagged as bugs, and tasks with no tags at all so she can sort them.

An issue can have many labels, which makes `labels` a has-many relation. For these, the Linear GraphQL API offers collection filters using `some`, `every` and `length`, as listed in the linear-api skill's reference in Anthropic's claude-tag-plugins repository:

```graphql
{ labels: { some: { name: { eq: "bug" } } } }
{ labels: { every: {...} } }
{ labels: { length: { eq: 0 } } }
```

Farida's first list uses `some`, which finds issues where a label is named "bug". Her second uses `length` compared with `eq: 0`, which finds issues without labels. The `every` form takes a condition to apply across all of an issue's labels.